If Claude has started asking for approval on every stored website login that it previously used without asking, a data reset in Claude Duet can explain it. Claude and Claude Duet work from one shared set of saved logins. The logins remain in your list after the reset, but "Always allow" is switched off for each one. The Claude Duet option with this effect is "Delete data." Saved logins are a US-only beta, arriving gradually on Pro, Max, and Ultra plans.